# Case study: working under organizational limits in Claude Code

An engineering organization reaches Claude through the Claude apps gateway. Three additions from Claude Code 2.1.361 (January 6, 2027) shape one month there.

Early in the month, an admin puts a monthly spend limit in place for the whole organization, a gateway feature that this release introduced. The admin knows the consequence: once spending reaches the limit, Claude stops for everyone. For that reason the admin watches the log events, which say when the organization's limit is nearly used up. The same kind of event reports when a group's shared budget is nearly spent.

Midway through the month, a developer named Tomas finds that his project needs more spending room. He asks from the terminal:

```
/usage-credits
```

Version 2.1.361 added this command for asking a Claude apps gateway admin for a higher spend limit. It makes a request, and Tomas waits for the admin's answer.

A colleague of his uses `opusplan` and sees a notice that planning is being done with Sonnet. The notice was also new in 2.1.361, and it has two possible causes. One is length, since `opusplan` plans with Sonnet in conversations past 200K tokens. The other is that Opus isn't allowed where she is working. Her conversation is short, well under 200K tokens, so she takes the second cause as the one to ask the admin about.